The crm-autopilot skill in Anthropic's Small Business plugin tells Claude not to present its lightweight CRM, built for owners who have no CRM, as a downgrade. For most of these owners, the skill says, it is the first time their pipeline has existed anywhere but their head. The sample introduction closes with: "And it exports cleanly if you ever move to a real CRM." The skill stresses that last sentence because owners avoid spreadsheet systems for fear of being stuck in one.